A school district's treasurer wants an assistant that studies departmental spending workbooks using the district's own review method. The developer works in Python, has seen only a TypeScript sample, and is unsure what form the list of abilities takes in his language.

In the Python SDK for Claude Managed Agents, skills are plain dicts in a list, passed as the `skills` keyword argument when the agent is created:

```python
agent = client.beta.agents.create(
    name="Financial Agent",
    model="claude-opus-5-6",
    system="You are a financial analysis agent.",
    skills=[
        {"type": "anthropic", "skill_id": "xlsx"},
        {"type": "custom", "skill_id": "skill_abc123", "version": "latest"},
    ]
)
```

The `"anthropic"` dict names the pre-built Excel skill. The `"custom"` dict points to the district's method by its ID from the Skills API, for which `skill_abc123` is a placeholder. Either dict may omit `version`, which defaults to `"latest"`. Agent creation uses the `managed-agents-2026-04-01` beta.